**Can CodeWords handle something that pulls from several systems at once, or only simple one-step jobs?**

It handles complex, multi-integration scenarios too. One example from Anthropic's case study of CodeWords, Agemo's Claude-powered automation platform, is a multi-source knowledge aggregator: an automation that gathers information from several places and uses it together. This one combines data from Jira, internal documentation, Salesforce and Supabase, and it answers support tickets directly in Slack. The study presented it as the kind of complex use case that non-technical users were able to create with CodeWords, which builds and deploys automations from a description given in conversation.